**Which identity a federated token acts as (Claude API)**

Tokens minted through a newly created Claude API federation rule act as a service account, currently the only kind of identity that creation accepts. You select the account by its tagged ID, not by its display name: a `service_account_name` sent in a write is ignored, since that field only reports the display name when the rule is read. The selection is written as `{"type": "service_account", "service_account_id": "svac_01SDCCSbTxrXDpWc1phhtcfK"}` in the rule's `target` field.